The icd10-cm-skill is part of Anthropic's Claude for Healthcare plugin and lives in the GitHub repository anthropics/healthcare at `plugins/healthcare/skills/icd10-cm/SKILL.md`. It extracts billable ICD-10-CM diagnosis codes from a clinical note the way a professional coder builds the claim. Its description lists the requests that call for it: "code this encounter", "assign ICD-10 codes", "what diagnosis codes apply" and "code this chart". It also applies when clinical documentation is being turned into claim-ready diagnosis codes.